Whenever she edited the prompt of her astronomy-club newsletter agent, Lena pasted the same text into a second "twin" agent that existed only so long jobs could be split in two. The pair kept drifting apart.

The twin is unnecessary in Claude Managed Agents (beta). Adding `{"type": "self"}` to `subagents.predefined_agents` lets the coordinator, the agent that delegates, spawn copies of itself. The entry mixes freely with string IDs and agent references in the same list. In Python:

```python
"predefined_agents": [
    image_captioner.id,
    {"type": "agent", "id": proofreader.id, "version": 4},
    {"type": "self"},
]
```

A roster holds at most one `self` entry, which can be spawned many times. The coordinator sees it listed under its own name, and no agent should be named `self`. Each copy starts with a fresh context and sees none of the coordinator's conversation, so every task must carry its paths, constraints and report format.